**Graceful Failure pattern**

Graceful Failure is an error-handling pattern for Claude Code slash-command workflows, found in the advanced-workflows reference of the command-development skill in Anthropic's plugin-dev plugin. Its deployment command runs the tests and checks the exit status. On failure it offers three options and waits for user input. The build step continues only if the test step succeeded.

```markdown
## Step 1: Tests
!`npm test`

if [ $? -ne 0 ]; then
  ERROR: Tests failed

  Options:
  1. Fix tests and retry
  2. Skip tests (NOT recommended)
  3. Abort deployment

  What would you like to do?

  [Wait for user input before continuing]
fi

## Step 2: Build
[Continue only if Step 1 succeeded]
```